## `tools/list` and file-receiving tools

`tools/list` responses from a Claude connector's MCP server should always include a file-receiving tool for any account that the server shows it to. This holds even when the request doesn't declare the experimental `io.modelcontextprotocol/files` extension. The capability check happens afterward, on each `tools/call`, whose `params._meta` can declare `upload`, `download`, both, or neither under MCP revision 2026-07-28. This value declares both:

```json
{
  "io.modelcontextprotocol/clientCapabilities": {
    "extensions": {
      "io.modelcontextprotocol/files": { "upload": {}, "download": {} }
    }
  }
}
```